**New to Claude: why does a teammate's batch code start with `client.beta()` and mine doesn't?**

*We both use the Java SDK to send Message Batches. Is one of us calling the wrong thing?*

Both can be right, because the path depends on what the batch needs. Ordinary Message Batches in the Claude Java SDK go through `client.messages().batches()`. A batch that relies on a beta feature goes through `client.beta().messages().batches()` instead.

```java
client.messages().batches()        // standard batches
client.beta().messages().batches() // batches that need a beta feature
```

If you later need a beta feature yourself, switching paths brings related changes. Import the params classes from `com.anthropic.models.beta.messages.batches`, expect result classes such as `BetaMessageBatch`, and name the beta with `.addBeta(...)` on the outer `BatchCreateParams` builder.